**Turned on multi-agent for my Claude Managed Agents agent and expected an advisor to come with it. Nothing. Why?**

The advisor is off until you ask for it. A `multiagent_20261001` config in Claude Managed Agents (beta, header `managed-agents-2026-04-01`) has three optional members, and their defaults differ. `workflows` and `subagents` both default to enabled. `advisor` alone defaults to disabled.

This config therefore leaves you with workflows and subagents on and no advisor:

```json
"multiagent": { "type": "multiagent_20261001" }
```

To get an advisor, add an `advisor` member with `"type": "enabled"` and give it a `model`. The `model` is required whenever the advisor is enabled, so the type alone is not enough.